**Q: Which knobs move the token overhead of the Claude browser toolset up or down?**

Its membership does. `browser_toolset_20260801`, the toolset behind Claude's browser use tool, starts at about 6,600 input tokens per request with default members. It also has four optional members, and enabling all four adds about 880 tokens, bringing the total to roughly 7,500. Going the other way, disabling members with `configs` brings the count down.

For any particular combination, measure instead of guessing. The token counting endpoint gives an estimate before you send the request, and the `usage` in the response reports the exact count afterward. Screenshots and text tool results returned during browsing consume additional tokens beyond this definition overhead.